`safeAreaInsets` marks the bounds within which an MCP App view in Claude should keep its controls. A view is one rendered instance of the app's UI. When the view is in the side panel, the area that Claude shows next to the conversation on the web and in Claude Desktop, Claude reports an inset on the edge next to the conversation. Some organizations and conversations don't have the side panel.